The `thinking` types `disabled` and `enabled` are both rejected by Claude Opus 5.5 at every effort level. `{type: "disabled"}` returns a 400 beginning `"thinking.type.disabled" is not supported for this model.`, and `{type: "enabled", budget_tokens: N}` returns the same error naming `"thinking.type.enabled"`. Omit `thinking` and lower `output_config.effort` instead. Claude Opus 5.6 and Claude Sonnet 5.6 return these same 400s, on Amazon Bedrock too, and also reject `thinking: {type: "between_tools"}`.

```json
{
  "model": "claude-opus-5-5",
  "max_tokens": 1024,
  "output_config": {"effort": "low"},
  "messages": [{"role": "user", "content": "Classify this ticket."}]
}
```